# Questions from a PyCharm user about Claude Code

**Can I use Claude Code without leaving PyCharm?**
Yes. Claude Code has an extension for JetBrains IDEs, which include PyCharm, IntelliJ and WebStorm. It gives you a diff viewer, selection sharing and a terminal session. Because it runs the CLI in the IDE's terminal, third-party providers work there too.

**I want several sessions going at once and a visual way to check the changes. Which surface is meant for that?**
Desktop is the surface aimed at parallel sessions and visual diff review. It also includes app preview, and computer use if you have a supported plan.

**Will my project configuration carry over if I use both?**
For local sessions it will. The CLI, Desktop and the IDE extensions read the same settings, `CLAUDE.md` and `.mcp.json` files, and you can mix them on one project.

**Part of my code sits on a cloud VM. How do I reach it?**
The desktop app can run Claude Code on a remote machine through an SSH session. Add an SSH connection, go to the **Code** tab, start a session and choose that machine. You need to be able to log in to it with `ssh`. SSH sessions also suit tasks that can keep running after you close your laptop. If you prefer a terminal, run the CLI on the VM itself.

**What do I give up by staying out of the CLI?**
Scripting and the Agent SDK are CLI-only, and Desktop and the IDE extensions trade some CLI-only features for visual review and editor integration.